A team runs a warehouse inventory agent on Claude Sonnet 5. They want it to gain a reordering function partway through a long session without paying to reprocess the whole history.

On the Claude API, `tool_addition` and `tool_removal` blocks change the tool set mid-conversation while preserving the prompt cache, but Claude Sonnet 5 does not support them. On that model, editing the top-level tool definitions forces a full cache rebuild.

The blocks are available on these models:

- Claude Opus 5, Opus 5.6, Opus 5.5 and Opus 4.8
- Claude Fable 5, Fable 5.1 and Fable 5.2
- Claude Mythos 5, Mythos 5.1 and Mythos 5.2
- Claude Sonnet 5.6 and Sonnet 5.5
- Claude Haiku 5.5

To stay in the Sonnet family, the team can move the agent to Claude Sonnet 5.5 or Sonnet 5.6 and send the beta header `mid-conversation-tool-changes-2026-07-01` or `inline-tools-2026-09-15`.